An incremental Claude Enterprise export will sometimes receive a chat that it already stored, so handling the same chat `id` twice must be safe (idempotent processing). An older chat returns past the saved pagination cursor after a new message, a move into or out of a project, or a deletion in claude.ai. A rename or other edit may not bring it back. This behavior belongs to the Compliance API chat list when it is sorted with `order_by=updated_at`.